**Budgeting and planning around a pre-standard Claude feature**

Price, rate limits, regional availability and long-term existence are all less settled for a Claude API feature that hasn't reached the standard API. Such a feature might cost a different amount, be limited differently, be absent from a region, change in a breaking way after notice, or be deprecated or withdrawn. These experimental offerings are beta features. A request opts in by naming one in the `anthropic-beta` header or, from a Claude SDK, in the `betas` parameter, as in this Python argument:

```python
betas=["feature1", "feature2"]
```